# How to Audit Your Eval with the `eval-audit-and-sweep` Skill

The audit is Phase 1 of "Picking the Right Model", a Code with Claude workshop. It was designed as a take-home: the live session covers Phase 2, a sweep of an eval across models and settings, and attendees run the audit on their own evaluation suites after the conference. The workshop README argues for auditing on the grounds that a sweep can be trusted only as far as the eval beneath it.

**1. Install the skill in your eval repo.** The skill is a Claude Code skill named `eval-audit-and-sweep`, kept in `.claude/skills/eval-audit-and-sweep/`. Its entrypoint, `SKILL.md`, routes to the two phases. The audit's checklist is `references/audit.md`, which sits beside `sweep.md` and `tau2-bench.md`.

**2. Know what the checklist covers.** `audit.md` is framework-agnostic and lists common "gotchas" in four areas:

- task design
- harness design
- metrics hygiene
- grader design, including the biases of LLM judges

According to the README, such problems quietly erode an eval's ability to give a high-signal verdict on which model is actually better for your use case.

**3. Open Claude Code in the eval repo and paste the prompt.**

> Use the eval-audit-and-sweep skill to audit this eval suite. Walk through task design, harness design, metrics hygiene, and grader design, cite specific files and task IDs, and offer to fix anything small you find.

The prompt names the same four areas as the checklist. It also asks Claude to tie its findings to specific files and task IDs, and to offer fixes for small problems it comes across.